**What does each tool call look like in the assistant-ui Managed Agents quickstart?**

Every tool has a card, registered in `components/tool-uis/` as a render-only assistant-ui toolkit (no client `execute`, no build plugin).

- `bash` appears as a terminal with the command, the Allow/Deny approval gate and then stdout, with error output in red.
- `web_search` shows the query as a chip and its `search_result` blocks as source cards.
- `web_fetch` shows the URL, then a preview of what came back.
- `read`, `write`, `glob` and `grep` show the path or pattern with collapsible output.
- `edit` shows `old_string` → `new_string` as a unified diff in assistant-ui's `DiffViewer`.
- `show_chart`, the app's custom tool, draws an inline SVG chart.
- Anything else, such as MCP tools or other custom tools, uses `ToolFallback`.